The Anthropic client SDK covers Claude Models on Google Cloud (Google managed) in eight languages: Python, TypeScript, C#, Go, Java, PHP, Ruby and Rust. Each language has an install step that provides its client for the offering, such as `AnthropicVertex` in Python and TypeScript. Plain cURL requests to the Agent Platform endpoint also work. One tool is an exception: the `ant` CLI doesn't support Claude Models on Google Cloud (Google managed).